Two Claude Code managed settings shape the sign-in flow for a Claude Enterprise organization. Sparing users the account-type chooser is the job of `forceLoginMethod`, whose values are `claudeai`, `console` and `gateway`; it is recommended, but the organization lock works without it. The lock itself blocks every org that isn't listed. Give it an array to permit several organizations, or a single UUID to permit one and have it selected automatically at login. That key is `forceLoginOrgUUID`.